Two kinds of file need updating after assertions for a skill's test cases have been drafted: the per-test-case `eval_metadata.json` files and the overall `evals/evals.json`. The user is also told what to expect from the viewer, namely that it presents both qualitative outputs and a quantitative benchmark. These tasks close Step 2 of the eval workflow in skill-creator, a skill in Anthropic's claude-plugins-official GitHub repository, and Claude carries them out while the test runs are still going.